`icon` is a string field on an entry of `managedMcpServers`, the Claude Desktop on 3P managed-configuration key that lists MCP servers. It sets the icon shown for the connector. The value is a PNG or JPEG image written as a base64 `data:` URI, with a maximum length of 4,096 characters. A PNG of 48 by 48 pixels or smaller works well. Icons should stay small, since Windows Group Policy holds the whole `managedMcpServers` list in one value of at most 65,535 characters.